Working Messages API code can fail on Claude Opus 5.6 for a reason that has nothing to do with the request body. The model needs data to be retained for 30 days, and only organizations eligible for zero data retention (ZDR) with this model are excused. The rule is new to anyone arriving from Claude Opus 4.1 through Claude Opus 5.5 or from Claude Sonnet 5, 5.5 or 5.6, because none of those models carries the designation that Claude Opus 5.6 (`claude-opus-5-6`) does: Covered Model.